What a key may do to Claude Platform workspaces through the Admin API can depend on who owns it. If the owning user or service account lacks permission for an action, the key lacks it too. The key also needs organization scope, since a single-workspace scope rules out these endpoints. This inherited-permission rule describes two kinds of credential: the personal key, which belongs to a user, and the service account key.